**Q: What do I have to say for Claude Code to bring in the plugin-structure skill?**

The skill's README, in the plugin-dev toolkit of anthropics/claude-plugins-official, lists the requests on which Claude Code activates it. Users trigger it when they ask to "create a plugin" or "scaffold a plugin", need to "understand plugin structure", want to "organize plugin components", or need to "set up plugin.json" (the plugin manifest). Wanting to "add commands/agents/skills/hooks" or needing "configure auto-discovery" help also appears on the list. According to the same README, questions count as well: asking about `${CLAUDE_PLUGIN_ROOT}` usage (the portable path reference), about plugin architecture, or about best practices activates the skill.